**Cache misses whenever the user types a follow-up. What's happening?**

*I'm on Claude Haiku 4.5 with thinking and prompt caching. Tool calls hit the cache nicely, but a regular text message from the user ruins it.*

That pattern is expected on Claude Haiku 4.5, which is outside the group of models that keep earlier thinking by default. The group consists of Claude Opus 4.5 and later Opus models, Claude Sonnet 4.6 and later Sonnet models, Claude Haiku 5.5, and every Claude Fable and Claude Mythos model.

On any other model, adding user content that isn't a tool result invalidates the Claude API prompt cache and strips all previous thinking blocks, Claude's earlier reasoning, from context. Your tool calls behave differently because user messages containing only tool results leave the cache valid.